**Delivering new customer tokens to a running agent without a restart**

A Linked billing customer's access token lasts at most 1 hour, so an agent that runs longer in a sandbox needs replacements while it works. Restarting isn't necessary, because the SDK picks up each new token once it is written. In the Claude Platform OAuth beta, the mechanism is a credentials file within a configuration profile, which Claude Code, the Claude Agent SDK, and the Anthropic SDK are all able to use as the place to read the token.